**How do I read a compliance review case on Claude Platform on AWS?**

*We use Claude Platform on AWS. Do I still send a bearer token to api.anthropic.com to get a review case?*

On Claude Platform on AWS, the beta Get Review Case request uses a regional AWS host and curl's `--aws-sigv4` signing with your AWS credentials:

```bash
curl https://aws-external-anthropic.$AWS_REGION.api.aws/v1/compliance/review/cases/$CASE_ID \
    -H 'anthropic-version: 2026-10-21' \
    --aws-sigv4 "aws:amz:$AWS_REGION:aws-external-anthropic" \
    --user "$AWS_ACCESS_KEY_ID:$AWS_SECRET_ACCESS_KEY" \
    -H "x-amz-security-token: $AWS_SESSION_TOKEN" \
    -H "anthropic-workspace-id: $ANTHROPIC_AWS_WORKSPACE_ID"
```

The region appears in both the hostname and the signing string. The session token travels in `x-amz-security-token` and the workspace ID in `anthropic-workspace-id`. `CASE_ID` is the `rvc_...` ID of the case, a record of your organization's messages that Anthropic flagged and sent for review.